**Code that marks the last message for caching**

Harnesses that use prompt caching on the Claude API may attach the `cache_control` breakpoint to whichever message comes last. That logic needs a special case when the last message is a one-turn reminder, because such a message accepts no marker; step back one position and mark the user turn ahead of it. The same reminder also cannot carry an image or any other non-`text` content. Both limits belong to the turn-scoped system message, the one sent with `"clear_at": "next_user_message"` under beta `mid-conversation-system-clear-at-2026-08-21`.